An internal wiki at a furniture manufacturer claims that every instruction pack given to Claude is checked automatically. The developer of the assembly-manual generator is about to rely on that line for a pack she uploads from her deployment script.

The packs are custom Agent Skills, and the check is Skill content scanning, which Claude Enterprise organizations can turn on. Its scope is custom Skills uploaded in claude.ai and Claude Cowork. It doesn't cover Skills uploaded through the Skills API (the `/v1/skills` endpoints) or through the Claude Console.

Her script uses the Skills API, so her Skill is not scanned even with the setting on, and switching to the Claude Console would not change that. The review is hers to do: go through `SKILL.md`, scripts, images and other bundled resources for unexpected network calls, unusual file access or operations unrelated to the Skill's stated purpose.